`skill_display_name` is null for a member's own skill, whether private or from a personal plugin, in rows from the beta Get Skill Usage endpoint (`GET /v1/organizations/analytics/skills`) on Claude Enterprise. The endpoint does not disclose the names of such skills to holders of an analytics key. One exception exists: if the skill's owner used it from Claude Code or Cowork during the requested period, the field shows the name that the client reported at the time of that use.